Listening in time, dispatching each event by type and limiting what handlers do are the three jobs for a Flutter app that handles Zoom Video SDK events. Registration of the listener happens before or right after the join; each `EventType` value gets mapped to a handler; and handler side-effects stay minimal and predictable. These steps make up the Event Handling Pattern in the partner-built Zoom plugin of the anthropics/knowledge-work-plugins GitHub repository.